Marisol, a DevOps engineer, has two automation goals for Claude Code. She wants to stop risky actions before they happen, and she wants files tidied once Claude has changed them. She is unsure whether a single trigger can serve both.

The goals call for two different hook events. A hook is a command that Claude Code runs at a specific point in its lifecycle, and the event names that point. `PreToolUse` runs before a tool call, so it is the event for blocking dangerous operations: it can stop the call before it executes. `PostToolUse` runs after a tool call completes, which suits auto-formatting and logging.

In `settings.json`, Marisol puts her safety check under `PreToolUse` and her formatter under `PostToolUse`. For each hook she provides a command and, optionally, a matcher that says which tools it applies to.